**A few of our machines have no maintenance records at all. In the Claude for Manufacturing ranking they'll land at the bottom as the most reliable, won't they?**

They should not. The bad actor mode of the plugin's breakdown-diagnosis skill ranks assets by downtime and failures, and it holds that "An asset with no history is not a good actor." Such an asset is unreported.

The mode tells Claude not to let a machine without maintenance records sit at the bottom of the ranking, where its position would imply reliability. Claude is instead to list unreported assets separately and say that they are unreported, following the plugin's shared file `absent-is-not-zero.md`.